**Q: First Zoom bot here. Before joining, how does it learn about the meeting? And if that lookup fails, it can just carry on and try joining anyway, right?**

No, it should stop. In Step 1 of the Linux Meeting SDK bot flow described by the partner-built Zoom plugin in `anthropics/knowledge-work-plugins`, a failed REST API call means the bot aborts, since it cannot proceed without meeting info. The lookup is a GET request to Zoom's meetings endpoint, authorized with a bearer access token:

```bash
curl "https://api.zoom.us/v2/meetings/{meetingId}" \
  -H "Authorization: Bearer YOUR_ACCESS_TOKEN"
```

From the response, the bot stores three things: the meeting number, the password and the start time.